Choosing a cloud route to Claude also settles which SDK client class the code uses, because every route has a class of its own. On Google's side, Claude Models on Google Cloud (Anthropic managed) calls for `AnthropicGoogleCloud`. On Amazon's side there are three options. An application on Claude Platform on AWS uses `AnthropicAWS`, one on Claude in Amazon Bedrock uses `AnthropicBedrockMantle`, and one that goes to Bedrock by way of `bedrock-runtime` uses `AnthropicBedrock`.